# Decision guide: which Claude visual fits the need?

The Claude apps offer several kinds of non-text response, which Claude uses instead of or alongside text when they are clearer. Matching the need to the right kind sets the correct expectations.

**The need is real-world weather or a recipe.** A data display widget handles this. Weather is powered by Google Maps, and Claude picks the temperature scale automatically: Fahrenheit for locations in the US, Celsius for all others. Recipes appear as formatted cards. Both widgets require web search to be enabled and render on web and desktop only.

**The need is an explanation of a process or system.** A custom visual fits. When a diagram would explain something better than prose, Claude can build one from scratch in the conversation, such as a flowchart showing how something works.

**The need is to explore one's own data.** This also calls for a custom visual. After a CSV upload, Claude can render a chart that the user can explore.

**Claude needs something from the user.** Interactive inputs cover this case. Claude poses a structured question with options to click or tap, so the user does not have to type.

## Widget or custom visual?

The deciding question is whether a fixed data source stands behind the display. Weather and recipe widgets pull from one. Custom visuals do not, and Claude instead generates the layout, the logic and the interactivity specifically for the question at hand. Custom visuals are in beta and are available on web and desktop only, so someone working from a phone should switch to one of those platforms to get them.